`hipaa-default`, Claude Code's mod for organizations under HIPAA, passes everything untouched apart from what its rules (`blocked-tool`, `unread-ceiling` and `direct-call`) refuse. A tool set to ask runs for a mod or a hook with nobody asked. The mod shows no card and calls nothing on `$`, the first argument of a mod's `($, e, next)` hook functions. Where one of its hooks fails, that hook's `.catch` refuses and passes the same callers.